In a repository where Claude Code Review is set to Manual, a developer may want one particular pull request reviewed every time it receives a push, without asking an admin to change the repository's setting. This can be done from GitHub as long as the pull request is neither a draft nor from a fork. The developer subscribes it by commenting `@claude review always`.